**Continuing work on a saved MCP record in a fresh chat**

Staff often add rooms to an event over several days, so Ana may open a new conversation with Claude to continue her offsite. The room booking MCP (Model Context Protocol) server still has the offsite saved, but the `event_id` handle that identifies it was returned in the earlier conversation and isn't available in this one. Claude needs a way to recover the ID before calling `add_room`. The server's developer provides it with a listing tool, one that returns the signed-in person's events together with their IDs.